`maxIterations: 10` is the third argument to `client.Beta.Messages.ToolRunner(...)` in the C# SDK for the Claude API, and it bounds the beta tool runner's loop. Before it come a `MessageCreateParams` with `Model`, `MaxTokens` and `Messages`, and then the tool list. Responses are consumed with `await foreach (var message in runner)`. When such a loop takes over history, it should `continue` without touching state if `message.StopReason != "tool_use"` or `TryPickToolUse` finds no tool use block, which lets it exit normally.

```csharp
var runner = client.Beta.Messages.ToolRunner(
    new MessageCreateParams
    {
        Model = Model.ClaudeOpus5_6,
        MaxTokens = 1024,
        Messages = [new BetaUserMessageParam { Content = "What's the weather in San Francisco?" }],
    },
    [getWeatherTool],
    maxIterations: 10
);
```